**NCMEC and CBRNE both came up in a conversation about CMEK exceptions. Are those the same exception or different ones?**

Different ones. Customer-managed encryption keys (CMEK) have three narrow cases in which Anthropic may preserve specific records under Anthropic-managed encryption, and those two terms illustrate separate cases.

Material reported to NCMEC under 18 U.S.C. § 2258A is an example of the first case, where the law requires Anthropic to retain records. CBRNE weapons development is an example of the second, exigent risk of serious harm, along with offensive cyberattacks and imminent threats of violence. These are examples, not complete lists. The third case is a violation of Section D.4 of the Commercial Terms of Service or equivalent terms in another applicable agreement with Anthropic.